**`content_scan.reason` for plugins in the Anthropic PHP SDK**

`content_scan.reason` is a plugins field that became an enum, a fixed set of values, in version 1.21.0 of the Anthropic PHP SDK (2026-12-14). Its values changed from kebab-case (words joined by hyphens) to snake_case (words joined by underscores):

```text
credential-exposure  ->  credential_exposure
```

Code that compares against the old strings stops matching, and no error signals the mismatch.